**I want my Claude Code mod to show a before-and-after change. I assume there's a separate Diff element for that?**

Diffs are drawn by the `Code` element, the same one a Claude Code mod uses for syntax-colored source. Set `format: 'diff'` and put one or more unified diff hunks in `source`. A hunk starts with an `@@` line, followed by lines marked `-` for removed, `+` for added, or a space for unchanged:

```javascript
Code({
  format: 'diff',
  source: '@@ -1,3 +1,3 @@\n # Mods\n-A mod is a plugin.\n+A mod is a plugin that runs code.\n Read on.',
})
```

In a terminal pane this draws a four-line diff with shading and line numbers. In the VS Code extension, `Code` shows the `source` as plain text instead, without the shading or the numbers.